**One of our Claude Code runner VMs needs to reach the Anthropic API directly again, but it's under the Agent Proxy egress rule. How do I reopen that, and will it last?**

On a Linux VM with the nftables rule for the self-hosted Agent Proxy (public beta), add a hosts entry for `api.anthropic.com`. Then add the Anthropic API's IPv4 inbound range to the rule's `direct_api` set:

```bash
sudo nft add element inet claude_runner direct_api '{ <api-range> }'
```

That change is temporary, because a reload or reboot closes direct access again. For runners that register directly, put the range in the set in `/etc/claude-runner-egress.nft`:

```text
set direct_api {
  type ipv4_addr
  flags interval
  elements = { <api-range> }
}
```